The caption under each photo on a pottery studio's class page came out blank. The developer's code looked for a top-level `text` field in Claude's reply, and the reply has none there.

A Claude Messages API response keeps the answer one level down. The outer object describes the message: `type` is `"message"`, `role` is `"assistant"`, `model` names the model, and `id` starts with `msg_`. The words themselves are in `content`, an array of blocks, where a text block has the form `{"type": "text", "text": "..."}`. Trimmed to those fields, a reply from `claude-opus-5-6` looks like this:

```json
{
  "model": "claude-opus-5-6",
  "id": "msg_013mHbppMPd2PrVJzGMZPt2D",
  "type": "message",
  "role": "assistant",
  "content": [
    {"type": "text", "text": "..."}
  ]
}
```

With the Anthropic Python SDK, the fix is to loop over the blocks of the returned `message` and keep the text ones:

```python
for block in message.content:
    if block.type == "text":
        print(block.text)
```